A shell script at a crop-advisory service on the Claude API already lists the times Anthropic staff viewed its messages. The agronomy team's developer now wants a second list of the times content was kept beyond the usual retention period, and expects to need another endpoint.

The same endpoint serves both lists. Access Transparency delivers preservation events on the Compliance API Activity Feed, and they are filtered the same way as `anthropic_access` view events. Only the activity type changes, to `cmek_preserve`:

```bash
curl --fail-with-body -sS -G \
  "https://api.anthropic.com/v1/compliance/activities" \
  --data-urlencode "activity_types[]=cmek_preserve" \
  --data-urlencode "limit=50" \
  -H "x-api-key: $ANTHROPIC_COMPLIANCE_ACCESS_KEY" \
  -H "anthropic-version: 2026-10-21"
```

The request authenticates with a Compliance Access Key, and the Compliance API must be turned on. Pagination and the response envelope (`has_more`, `first_id`, `last_id`) are shared with the rest of the Activity Feed.